**What can actually go wrong if I boil a labeled yes/no eval down to one score? My Claude app decides whether an email is a sales lead.**

The single score can hide what changed between variants. Imagine a new prompt that "wins" on accuracy. It may have become pickier, so that more of its flagged emails are real leads (higher precision) while it misses more real leads overall (lower recall). Or it may have shifted the false-positive rate, the share of non-leads wrongly flagged. One number shows neither movement.

Whenever the eval dataset for a Claude app has labeled positive and negative cases, don't collapse grading into a single pass-rate. Report precision, recall, specificity and false-positive rate separately, alongside overall accuracy, so that a trade like this one is visible.